**`cost_type`**

`cost_type` labels the cost component of a row in `GET /v1/organizations/analytics/user_cost_report`, the legacy Get Per-User Cost endpoint for Claude Enterprise plans. The possible values are `tokens`, `web_search` and `code_execution`. When a row reports the combined total rather than one component, the field is null. Grouping by it returns one row per component:

```bash
curl -G https://api.anthropic.com/v1/organizations/analytics/user_cost_report \
    -H 'anthropic-version: 2026-10-21' \
    -H "Authorization: Bearer $ANTHROPIC_API_KEY" \
    -d 'starting_at=2026-09-01T00:00:00Z' \
    -d 'group_by[]=cost_type'
```